**What changes when porting a Workspace update between platforms**

Moving a Workspace update script from `api.anthropic.com` to Claude Platform on AWS or Google Cloud (Anthropic managed) touches few lines, judging by the sample requests. The URL changes. Authentication changes from an API key bearer header to SigV4 signing on AWS or a `gcloud` access token on Google Cloud. AWS also adds `anthropic-workspace-id`. Unchanged are these headers:

```bash
-H 'Content-Type: application/json' \
-H 'anthropic-version: 2026-10-21'
```

The JSON fields `display_color`, `external_key_id`, `name`, `tags` and `user_profile_id` are identical in all three Update Workspace samples. An AWS KMS key on AWS is specified by ARN, and an attached key or user profile cannot later be swapped or detached.